Nothing has failed in a car leasing comparison chatbot for weeks, so its team assumes that rewriting earlier messages is harmless. The chatbot calls the Claude API with preserved thinking and never sets `thinking.block_binding.prefix_mismatch_behavior`.

Silence isn't evidence here. A thinking block fails the prefix check when content before it changed after it was produced. With the setting unset, some models let such a block through: Claude reads it unchanged, and it is billed. Sending the `thinking-binding-controls-2026-08-01` beta header makes this visible in the response's `input_transformations` array:

```json
{
  "type": "thinking_mismatch_allowed",
  "path": "messages.1.content.0",
  "reason": "prefix_binding_mismatch"
}
```

This entry appears only where the setting is unset, and only on some models. Like `thinking_dropped` with the same reason, it means the team's code changed something and should be fixed. Sending the header with `"error"` on every request turns such a failure into a 400 error on every model.